**Which tool edits leave Claude's preserved thinking valid**

Changing `tools` mid-conversation can invalidate thinking on Claude models with preserved thinking, but one kind of tool can be added, updated, or removed freely for a while. That window lasts as long as no message and no tool search result has referred to the tool, because until then neither Claude's context nor the prefix check includes it. Once referenced, edits to it count. The Claude API setting that creates the window is `defer_loading: true`, and toggling the setting itself is treated as a change to `tools`.